**Where do the project and workspace go when I stream a Managed Agents thread through Google Cloud (Anthropic managed)? A header?**

Both go in the URL path. On Google Cloud (Anthropic managed), a call to the beta Stream Session Thread Events endpoint targets `claude.googleapis.com`, with the project, the `global` location and the workspace ID ahead of `/invoke/v1/sessions/...`:

```bash
curl https://claude.googleapis.com/v1/projects/$ANTHROPIC_GOOGLE_CLOUD_PROJECT/locations/global/workspaces/$ANTHROPIC_GOOGLE_CLOUD_WORKSPACE_ID/invoke/v1/sessions/$SESSION_ID/threads/$THREAD_ID/stream \
    -H 'anthropic-version: 2026-10-21' \
    -H 'anthropic-beta: managed-agents-2026-04-01' \
    -H "Authorization: Bearer $(gcloud auth application-default print-access-token)"
```

For authentication, the bearer token is an access token printed by `gcloud auth application-default print-access-token`. The request streams one thread's events as server-sent events and sends the Managed Agents beta header `managed-agents-2026-04-01`.